**Tool reference: the Actively plugin for Claude**

The Actively plugin, offered in the Claude marketplace as "1:1 account agents for GTM teams" (GTM meaning go-to-market), connects Claude to Actively AI's always-on per-account agents. Its listing claims that those agents help users drive the next best action and win more deals. The plugin provides 13 tools, and their names fall into five groups.

| Group | Tools | Count |
|---|---|---|
| Agent memory | `get_agent_memory`, `get_agent_memory_sections`, `get_bulk_agent_memory`, `search_agent_memory` | 4 |
| Agent decisions | `get_agent_decisions`, `get_agent_decisions_sections`, `get_bulk_agent_decisions` | 3 |
| Smart fields | `generate_smart_fields`, `get_smart_field_schemas` | 2 |
| Workflows | `get_workflow_instructions`, `list_workflows` | 2 |
| Accounts | `get_recent_account_activity`, `lookup_accounts` | 2 |

Memory and decisions are the two largest groups, and together they account for seven of the 13 tools. Their names run in parallel. Each group has a plain tool (`get_agent_memory` and `get_agent_decisions`), a tool ending in `_sections` (`get_agent_memory_sections` and `get_agent_decisions_sections`), and a bulk tool (`get_bulk_agent_memory` and `get_bulk_agent_decisions`). The parallel breaks in one place: memory has a fourth tool, `search_agent_memory`, while no search tool appears among the three for decisions.

Of all 13 names, nine begin with `get_`. The four exceptions are `generate_smart_fields`, `list_workflows`, `lookup_accounts` and `search_agent_memory`.